Two years of staff turnover have left a museum's audio-guide Q&A app, built on the Claude API, with a folder of visitor questions and "correct" answers that nobody has opened lately. The new maintainer would like to trust it for the next release.

That folder is an existing eval set, and the `/claude-api build-eval` workflow audits it before deciding how much to reuse. The audit covers the cases, the runner that sends them through the app, and the grader that scores the outputs. Two further questions go directly to the app's owner, and Claude does not infer the answers from the files. First, do these inputs still represent real traffic? Second, where did the expected outputs come from: were they written by a person, verified by a person, or produced by a model? If a model produced them, the owner also needs to say which model.